A visual-effects artist who codes her own filters wants to brighten frames from a Zoom Video SDK app on Windows. She expected red, green and blue values for every pixel, but the frame offers three buffers of unequal size.

The frames are YUV420 in the I420 planar layout, which the Raw Video Capture example in the partner-built Zoom plugin (Anthropic's knowledge-work-plugins repository) explains. Planar means that each component sits in its own block. The Y plane comes first and holds luminance, or brightness, at full resolution: width × height bytes. The U plane follows with blue-difference chrominance, and the V plane comes last with red-difference chrominance. U and V are each at quarter resolution, (width/2) × (height/2) bytes, which explains the unequal sizes. Brightness lives in the Y plane, which she reads with `GetYBuffer()`.